Long-running, event-based agents, as the description of the Anthropic and Rogo webinar "Building Long-Running Agents for Finance with Rogo and Claude" presents them, have three traits. They run in the background, they wake up when something happens, and they carry work forward without someone prompting them. The description sets them against a picture it says many teams still hold, in which an agent is a watchlist alert that sends a notification.